# Worked example: a chained delete held by Blast Radius

Blast Radius is a Claude Code mod that stops risky Bash commands, measures what they would touch and waits for a decision. Suppose Claude calls Bash with this line:

```bash
cd app && rm -rf build && git reset --hard
```

**Where it measures.** The mod follows `cd`, `pushd`, `popd` and `git -C` when they appear on the same command line, so it looks at `build` inside `app`. With no such move, it would start from the session's working folder. Had the line used `cd -`, or had `app` not existed, measuring would be impossible. The pane would say so, and the command would still be held.

**What it measures.** Only the first risky part of a line gets a report, which here is `rm -rf build`. The `git reset --hard` that follows is not measured.

**What the report contains.** The first 10 files are listed. The count comes from `find` and the size from `du -k`, so the size is space on disk to the nearest kilobyte. Treat the count as approximate: a path matched twice is counted twice, and a file whose name contains a line break is left out. A very large `build` tree may take a few seconds to measure.

**The decision.** The command itself is shown on one line and cut off if it is long. Pressing `1` (Proceed) runs the entire line as written, including the unmeasured reset. Pressing `2` (Cancel) refuses it. You can also click either button, or Tab to it and press Enter. In the band above the prompt, the number keys work only with an empty input.